`automation-builder` is a component of the ActiveCampaign plugin for Claude. It designs, troubleshoots and optimizes marketing automations. The plugin's marketplace listing names four situations in which it is meant to be used: when the user wants to build workflows, set up triggers, create drip sequences, or debug why an automation isn't working.